**Q: What data will I see when I retrieve a service account through the Claude API? I'm mostly hoping for who created it and when.**

The example 200 response from the Get Service Account endpoint (`GET /v1/organizations/service_accounts/{service_account_id}`, a beta organization endpoint) includes `created_at` and `created_by_actor_id`. It has eleven fields in all. Five describe the account: `id`, `name`, `description`, `organization_role` and `type`. The remaining six form three pairs of a timestamp and an actor ID: `created_at` with `created_by_actor_id`, `updated_at` with `updated_by_actor_id`, and `archived_at` with `archived_by_actor_id`. The returned object is a `BetaServiceAccount`. Calling the endpoint takes an OAuth access token with the `org:admin` scope; Admin API keys are not accepted.